**I manage a pile of vendor contracts and keep losing track of when they renew. Could I just ask the Docusign plugin for Claude about that in plain language?**

That matches what the Docusign plugin's listing in the Claude marketplace describes. It says that users can use natural language to connect with their agreement data and "instantly surface insights like renewal dates and key obligations". Renewal dates are one of the two example insights that it names, and key obligations are the other. The listing adds a third capability alongside connecting to data and surfacing insights: creating automated workflows, which it says "keep your business moving faster and with less friction." All three are the listing's claims about the Docusign plugin.